A garden centre's developer, Oluwaseun, wants the shop's chatbot to search only two horticulture sites and to stop after three searches. So far he has written these limits into the prompt as polite requests.

The `web_search_20260318` tool in the beta Messages API takes them as fields. Its optional fields are `allowed_callers`, `allowed_domains`, `blocked_domains`, `cache_control`, `defer_loading`, `max_uses`, `response_inclusion`, `strict` and `user_location`. With `allowed_domains`, only the listed domains appear in results, and it cannot be used alongside `blocked_domains`. The `max_uses` field caps how many times the tool can be used in the API request.

```json
{
  "type": "web_search_20260318",
  "name": "web_search",
  "allowed_domains": ["example.com", "example.org"],
  "max_uses": 3
}
```

He can also add `user_location`, which supplies the user's location for more relevant results. Web fetch fields such as `use_cache` and `citations` are not part of this definition.